**I made a throwaway Linked billing app while learning and have some half-finished edits on it. How do I get rid of it?**

Deal with the edits first. Open the app's **Settings** tab in the Claude Console and save or discard any unsaved changes. Then, under **Danger zone**, click **Delete app** and confirm with **Delete app**. There's a second route: on the [OAuth apps](https://platform.claude.com/customers/oauth-apps) page, the app's row menu has **Delete**. Check that you picked the right app, because deleting a Linked billing app (Claude Platform OAuth, in beta) can't be undone. It unlinks every customer, revokes every OAuth token, and stops the client ID from working. If anyone linked to it, tell them beforehand, because Anthropic doesn't email them.